**Q: In the Claude Code Usage Report, how can I tell API usage from subscription usage? And what does a null `subscription_type` mean?**

Two fields in each record from the Claude API's beta endpoint `GET /v1/organizations/usage_report/claude_code` cover this.

`customer_type` gives the type of customer account. It is `"api"` for API customers and `"subscription"` for Pro/Team customers, so it is the field to use when separating the two kinds of Claude Code usage.

`subscription_type` gives the subscription tier for subscription customers, with the value `"enterprise"` or `"team"`. For API customers it is `null`, so a null there is expected and is not an error. The field is also optional, so your parsing code should cope with it being absent as well as being null.